**Q: Before I clone claude-quickstarts to try the docker-memory demo: am I right that I can skip installing Python on my machine?**

Yes. The Python SDK lives in the container image, so the host needs no Python. The docker-memory demo, which runs managed-agent sessions with a persistent memory store on your own hardware, needs these on your side:

- Docker
- `jq`
- the `ant` CLI, version 2.0 or later
- a credential: run `ant auth login` once, or have `ANTHROPIC_API_KEY` exported in your shell

The CLI installs with Homebrew:

```sh
brew install anthropics/tap/ant
```